`MDB_ATLAS_API_KEY` and `VOYAGE_API_KEY` are optional settings in the MongoDB Atlas cookbook for Claude Managed Agents, and setting one of them enables the live-embedding and reranker paths. `MDB_ATLAS_API_KEY` uses the MongoDB Atlas AI endpoint, which serves both `/v1/embeddings` and `/v1/rerank`. `VOYAGE_API_KEY` uses the `voyageai` SDK. Setting `ENABLE_RERANK=1` adds the reranker as a second stage. With neither key set, the notebook still runs, because its seed fixture of example data ships precomputed embeddings.